**Finding slow spots in Claude API code with Claude Code**

When code built on the Claude API keeps people waiting, a developer needs to locate the waits and then see how quicker settings fare. Claude Code 2.1.319 added a command that covers both steps. It looks for the places where your Claude API code causes the wait, and faster settings are tried against your own eval. The command is `/claude-api latency-optimize`.